The launch checklist for a small integration at a board-game publisher has three boxes ticked: key created, parser tested, storage ready. The integration will save a record each time an admin vouches for a Claude security setting.

One step is missing. Those records are attestation data from the Security posture page in claude.ai, read through the Compliance API. An attestation is a person's recorded statement about a security control, and the data identifies that person: user IDs, email addresses, IP addresses and user agents are all exposed. These values are personal data, and whatever the publisher stores will still exist after an admin stops being a member of the organization.

The developer should add a fourth box, telling the people who attest, and tick it before the first collection runs.